**`ComputerScreenshotToolUseBlock` in the Claude Messages API**

`ComputerScreenshotToolUseBlock` is the `tool_use` block for the `screenshot` action of the computer toolset in the Claude Messages API. The action takes a screenshot of the screen. The block sets `name` to `"screenshot"` and `toolset_name` to `"computer"`, and its input has the type `ComputerScreenshotInput`. Its fields are:

```
type: "tool_use"
id: string
caller: ToolUseCaller
input: ComputerScreenshotInput
name: "screenshot"
toolset_name: "computer"
```